Can an application on Amazon Bedrock, including bedrock-runtime, give Claude files that persist between sessions? It can, with any Claude 4 or later model, and the feature has stable status there. The same status applies on Claude Platform on AWS, on Microsoft Foundry, on both the Anthropic managed and the Google managed forms of Claude Models on Google Cloud, and on the Claude API itself. The feature is Anthropic's memory tool.